**Q: How does the protocol template in Anthropic's clinical-trial-protocol skill want objectives and endpoints laid out?**

It uses a table. In FDA-Clinical-Protocol-Template.md, an asset of the clinical-trial-protocol skill in Anthropic's anthropics/healthcare GitHub repository, Section 3 (Objectives and Endpoints) has three columns: Objectives, Endpoints, and Justification for Endpoints. The rows are grouped into three tiers: Primary, Secondary and Tertiary/Exploratory. An objective is the scientific question the study is meant to answer, and an endpoint is the specific measurement or observation used to assess the effect of the study intervention. In all three tiers, the justification column carries the same instruction: "Briefly explain why the endpoint(s) were chosen."